**Constraining reasoning on Claude Opus 4.6**

Claude Opus 4.6 may, in some cases, think at length, inflating thinking tokens and slowing its responses. Two fixes exist: lowering the `effort` setting, which reduces overall thinking and token usage, or adding explicit instructions that constrain its reasoning. A sample instruction:

```text
When you're deciding how to approach a problem, choose an approach and commit to it.
Avoid revisiting decisions unless you encounter new information that directly
contradicts your reasoning. If you're weighing two approaches, pick one and see it
through. You can always course-correct later if the chosen approach fails.
```